**Claude's OpenTelemetry traces and OTLP endpoints**

Claude's OpenTelemetry traces, announced by Anthropic for the Claude Platform on October 14, 2026, are not limited to a fixed list of observability products. They work with any OpenTelemetry tool that accepts a standard OTLP endpoint. The traces originate from Claude Managed Agents, the Messages API, and Anthropic SDKs, and were in public beta at the time of the announcement.